`ttlMs`, the caching hint in milliseconds on Model Context Protocol (MCP) 2026-07-28 results such as `ReadResourceResult`, has two cases. A value of 0 means the response SHOULD be considered immediately stale, and the client MAY re-fetch each time it needs the result. A positive value means the client SHOULD consider the result fresh for that many milliseconds, counted from when the response was received.